A podcast show-notes service alerts its operators when a model call fails over storage settings, but the alert only watches for status 400. When the team tries Claude Mythos 5, failures go unflagged.

Covered Models (Claude Fable 5.2, 5.1 and 5, Claude Mythos 5.2, 5.1 and 5, and Claude Opus 5.6) require 30-day data retention unless the organization qualifies to use them with zero data retention. On the Claude API, a configuration that doesn't meet the requirement produces a 400:

```json
{
  "type": "error",
  "error": {
    "type": "invalid_request_error",
    "message": "In order to access this model, your organization or workspace must have data retention enabled."
  }
}
```

Claude Mythos models are the exception: they return a 404 `not_found_error` instead. The alert should watch both cases, and it should treat the 404 as ambiguous, because it can also mean the organization has no access to the model.